**Do I really need a catch block for every single status in the Claude C# SDK? That's a lot of boilerplate.**

You don't. The `Anthropic.Exceptions` namespace has classes that group statuses. `Anthropic4xxException` takes every 4xx response, `Anthropic5xxException` takes every 5xx response (500, 504, and 529, for example), and `AnthropicApiException` takes every error response of either kind.

The 4xx group is also how you handle a status that has no class of its own, such as 402: catch `Anthropic4xxException` and compare its `StatusCode` property. Since a class catches its subclasses too, list narrower classes ahead of broader ones. Here `CallClaudeAsync` is your own method:

```csharp
try
{
    await CallClaudeAsync();
}
catch (Anthropic4xxException e)
{
    Console.WriteLine(e.StatusCode);
}
catch (Anthropic5xxException)
{
    // 500, 504, 529, and other 5xx
}
catch (AnthropicApiException)
{
    // any other error response
}
```